`Init:0/1` on a new pod, in a Helm rollout of a Claude Enterprise MCP tunnel that doesn't finish, directs you to the server certificate's Secret. Check whether the Secret exists and has all of its keys. If the Secret or one key is missing, there are two ways to repair it: run setup again, or create `tunnel-tls` again.